**YAML limits for `.claude/approvals.yml`**

`.claude/approvals.yml`, the policy file that tells Claude Approvals who has to approve a pull request, accepts only part of what YAML allows. It has to be one YAML document, and Approvals refuses a file that is not. Three other YAML features get at least a warning when they appear: anchors, aliases, and `!!` tags.